**We have .docx product manuals with embedded photos, and we want Claude's answers to cite them. Which format should we send?**

Send PDF. For .docx files that contain images, convert them to PDF format first and use Claude's PDF support. That gives you built-in image parsing, and it allows citations from the PDF document.

The `document` content block doesn't support .docx itself, and the general advice of converting unsupported formats to plain text is not the recommended route when the Word file has images. After conversion, you can upload the PDF through the Files API and reference it with citations enabled:

```json
{
  "type": "document",
  "source": {
    "type": "file",
    "file_id": "file_011CNha8iCJcU1wXNR6q4V8w"
  },
  "citations": { "enabled": true }
}
```